**The `service_tiers[]` filter**

`service_tiers[]` is an optional array parameter on the Claude API's beta Get Cost By Dimension endpoint that keeps only usage from chosen service tiers. It recognizes six values: `batch`, `flex`, `flex_discount`, `priority`, `priority_on_demand` and `standard`. Pairing it with `group_by[]=service_tier` breaks the cost out tier by tier. An Admin API key or a key with the `read:analytics` scope is required, and organizations with HIPAA readiness enabled receive a 400 error.

```http
GET /v1/organizations/analytics/cost?starting_at=2026-09-01T00:00:00Z&service_tiers[]=priority&service_tiers[]=priority_on_demand&group_by[]=service_tier
anthropic-beta: analytics-usage-cost-2026-08-24
```